**Q: I've compared OEE across plants for years, and the definitions always differ. Does the claude-for-manufacturing pulse day record say how its figure was built?**

It does, through two required strings. `quality_convention` states whether quality was "good ÷ (good + scrap)" or first-pass yield, as the report stated it. `oee_basis` states how the site's OEE figure was rolled up, and which assets were excluded and why.

The pulse day record contract's worked example fills them in like this:

```yaml
quality_convention: "good ÷ (good + scrap); no rework column"
oee_basis: "time-weighted across 5 assets; DOOSAN-PUMA-03 excluded, no output recorded"
```

In that example the site figure is time-weighted, and one asset was left out because it had no recorded output.